`task-budgets-2026-03-13` is the beta header for task budgets on Claude Platform. Four of the five platforms offer task budgets in beta: the first-party Claude API, Claude Platform on AWS, Google Cloud Vertex AI and Microsoft Foundry. Amazon Bedrock does not support them, so Bedrock code needs the first-party Claude API or a different approach.